A team lead in Tokyo is writing setup notes for new hires who will speak to Claude Code in Japanese. He isn't sure where the choice is made, or whether the value should be a word or a two-letter abbreviation.

Claude Code voice dictation takes its language from the `language` setting, which can be changed in `/config` or directly in settings. The value can be either the BCP 47 language code, which is `ja` for Japanese, or the language name:

```json
{
  "language": "japanese"
}
```

His notes should mention that this setting also controls Claude's response language, and that the CLI dictates in English when it is empty. New hires turn dictation on with `/voice`, which reports the dictation language. They need a Claude.ai account sign-in and a local microphone.